**I've applied the claude-quickstarts webhook-demo and now the Modal provider wants an environment ID. How do I get it?**

Read it from the lockfile that `ant apply .` wrote. From `managed-agents/self-hosted-sandboxes/webhook-demo/` in anthropics/claude-quickstarts, run:

```sh
jq -r '.resources["./environments/webhook-demo.yaml"].id' claude-lock.json
```

The output is the `env_...` ID of the self-hosted environment, which is the value a provider needs. `claude-lock.json` is the file in which `ant apply` records the IDs of the resources it created. For where to put the ID, follow the README in `modal/`. The other webhook-started providers (`cloudflare-containers/`, `cloudflare-worker/`, `daytona/` and `vercel/`) work the same way: each one's README says where the `env_...` ID goes and how to start a test session.